# Fix a file, ask an administrator, or turn Code Mode off

Making `~/.claude.json` writable is the remedy when Claude Code's experimental Code Mode, which has Claude run tool calls from JavaScript, fails to start with `couldn't save your answer`. A question to your administrator about the managed setting is the step to take for `your organization's settings don't allow it`. Turning the feature off, so that the notice no longer shows, is the action for `it isn't offered yet to organizations under HIPAA`. Each reason is also visible in `/status`.